Invoice-chase, a skill in Anthropic's Small Business plugin, matches customers by email in its recent-payment check wherever both the ledger and the processor or storefront expose one. Otherwise it matches by name and marks the row "name match only — verify". Email is the stable key, because processor and ledger records for the same person routinely differ in name form. Airwallex is checked through the invoice's own `payment_status`, in one list call with no date window. An invoice reading `PAID` while the ledger still carries the balance is "possibly paid — verify."